# Questions a new teammate asks about Claude Tag

You have joined a team whose Slack channel includes Claude. That is Claude Tag, available for Team and Enterprise accounts, which puts Claude in a team's workspace.

*Can I give Claude work, or does it answer to one person?*
Anyone in the channel can hand Claude something new. Claude Tag was built for collaboration, so you may also add to a request that a colleague started.

*How do I tell what it is doing?*
Claude divides a task into steps, and its progress through them is visible to everyone as it works.

*Do I need to stay and watch?*
No. Claude can carry on while you attend to other priorities. It lets you know in two situations: when the task is done, and when a decision calls for your input.

*What if I'm away from my usual computer?*
Checking in and following up are possible from any device that your workspace is connected to.

*Claude speaks up more in one channel than in another. Why?*
The channels may be set differently. For every individual channel that Claude is added to, the organization can decide what Claude works on, how often it chimes in and how much it is allowed to do on its own.

*My colleagues give it harder tasks than I expected. Is that reasonable?*
It is. Claude picks up the team's styles and preferences, which lets a team assign it more demanding tasks over time.